**Why a read-only memory file can differ on disk from the stored copy**

The local copy of a read-only memory file in a self-hosted Claude Managed Agents (beta) sandbox may temporarily contain text that the memory store never received. The divergence ends when the next remote change overwrites the local edit. The edit never travels upward, because a store attached with `access: "read_only"` uploads nothing. The tool that can produce this situation is `bash`, whose edits to the store's directory are not blocked locally.